**I've got my conversation with Claude set up for the curriculum exercise in Claude Academy's teaching AI Fluency course. What should we discuss about automation?**

In "Exploring AI's Impact on Your Curriculum", the automation discussion has two connected parts. First, explore with Claude the routine tasks in your field that AI automates today, along with those it may likely automate soon. Second, discuss what that could mean for your students: automation may make certain foundational concepts more important and others less important. A prompt could be, "Let's list the routine tasks in my field that AI handles now or may soon, then consider which foundational concepts gain or lose importance for students as a result."